**Shared claims can't single out an agent**

A claim with the same value across several agents tells an authorization server nothing about which one is asking. The `sub` claim is no better, since it can change. When a self-hosted Claude Managed Agents deployment presents a workload authorization grant (its signed JWT request for an access token), the server relies on neither. It looks the agent up among those that the operator listed for it, matching on two claims taken together: `iss` and `agent_id`.